Rate limits in the Claude Console (`https://platform.claude.com/spending/rate-limits`) is where admins cap how much of the organization's limits Claude Code may use. Claude Code usage is rate-limited separately, and its traffic runs in the Claude Code workspace, which Anthropic creates automatically when a member first signs in with a Console account. That workspace is also the only one that supports per-user monthly spend limits.